A computer science lecturer in Nairobi could not travel to Japan during term. She had seen the agenda for a Claude event in Tokyo and asked whether she could still watch any of it afterwards, to prepare a seminar.

She can. Keynotes, demos and conversations with the teams behind Claude were recorded at Code w/ Claude 2026 Tokyo and are available to replay. The event's pages on claude.com describe the material this way: "Keynotes, demos, and conversations with the teams behind Claude. Recorded at Code w/ Claude 2026 Tokyo and ready to replay."

The live agenda ran on Japan Standard Time (JST), from check-in and breakfast at 08:30 to the end of the closing reception at 18:00. Because the recordings can be replayed, the lecturer is not tied to those hours and can watch when her teaching schedule allows.